Will a chat opened from a Cowork session still be there once its owner's project is gone? It may not be. When the removal of a project in claude.ai's new projects experience (one ongoing conversation in which Claude starts a thread per task) also removes the Cowork session from which the owner opened the chat, the chat can stop accepting messages and cannot be counted on to remain. The chat can be in any project or none. Claude Enterprise organizations should expect this possibility whenever they call the Compliance API's Delete project on such a project.